How the study intervention is given, what is checked afterward (vital signs, for example), what happens at later follow-up and unscheduled visits, and whether an assessment calls for a specifically qualified person such as a physician or psychologist all need a place in a trial protocol. So does recording, at the final visit, why a participant discontinued or withdrew early. `FDA-Clinical-Protocol-Template.md`, an asset of the clinical-trial-protocol skill in the anthropics/healthcare GitHub repository, raises these items in Section 8.1, Efficacy Assessments.